One way to practice evaluating AI content is to work in a subject where you already have strong knowledge. A cook might open a fresh chat and ask Claude for three analyses of fermentation techniques, and a photographer might request three explanations of depth of field. Each response is then judged on its quality, its reasoning and Claude's behavior, which the AI Fluency framework calls Product, Process and Performance Discernment. Claude Academy's AI Fluency Framework Foundations course names this exercise Expert Discernment.